An `api-key` header takes the place of a bearer token in this curl upload of a new skill version. `ANTHROPIC_FOUNDRY_RESOURCE` supplies the first part of the host name, `SKILL_ID` selects the skill, and `-F` attaches a file to the `files[]` form field.

```bash
curl https://$ANTHROPIC_FOUNDRY_RESOURCE.services.ai.azure.com/anthropic/v1/skills/$SKILL_ID/versions \
    -H 'Content-Type: multipart/form-data' \
    -H 'anthropic-version: 2026-10-21' \
    -H "api-key: $ANTHROPIC_FOUNDRY_API_KEY" \
    -F 'files[]=@/path/to/file'
```

The platform is Microsoft Foundry, and the method being called is the Claude API's beta Create Skill Version.